The Datadog connector for Claude has three tools for traces and spans: `get_datadog_trace`, `search_datadog_spans` and `aggregate_spans`. One is named for traces and the other two for spans. They are part of the 24 tools shown on the connector's Claude marketplace listing, which describes an integration for debugging and resolving issues using Datadog telemetry.